**Unconfigured tools: do they ask first?**

*I figured a Claude agent with no permissions set would ask before doing anything. Safe default, right?*

That assumption holds for only one tool type. In the Claude Managed Agents API (beta), the default depends on the kind of tool:

- The agent toolset defaults to `always_allow`, so calls run without a check.
- Custom tools also default to `always_allow`.
- MCP toolsets default to `always_ask`, so each call waits for your approval.

Amazon Bedrock handles this differently. When a request there sends an agent toolset or MCP toolset without a permission policy, the toolset gets `auto`, where the server determines whether to allow, deny or ask. If `auto` isn't available, it gets `always_ask`.